**Worked Example: A Complaint About a Sponsor Booth at Code with Claude**

In this hypothetical case, an attendee at Code with Claude sees sexualized images on display at a sponsor's booth. The conference's Code of Conduct applies at each stage.

**The rule.** Sponsors are subject to the Code. They and their staff must not use sexualized images, activities or other material at any booth, session or event associated with the conference. A parallel rule covers Anthropic's organizers and staff, who will not use sexualized clothing, uniforms or costumes or otherwise create a sexualized environment, and Anthropic staff are held to the standard that applies to all other participants.

**The choice.** The attendee could ask the booth staff to stop, but is uncomfortable speaking directly. The Code then says to contact conference staff as soon as possible, either at the registration desk at the main entrance or at codewithclaude@regsvc.com. An anonymous report is possible, but this attendee reports in person and brings a colleague for support.

**The report.** Staff ensure that the attendee is safe and out of earshot, may bring in other staff, and then ask what happened. Nobody asks the attendee to confront the booth staff. The attendee's identity is not disclosed to the individual involved or to other attendees.

**The response.** A staff member addresses the issue immediately. Once asked to stop, the people responsible must do so at once. Organizers may take whatever action they deem appropriate, up to and including a formal warning, removal without refund, or engagement with local law enforcement. Anthropic also reserves the right to remove any attendee without refund for violating the Code or the Conference Terms & Conditions.

**Afterward.** The team can provide an escort or other assistance for the rest of the conference and help the attendee reach venue security, local law enforcement or local support services.